The code `thread_fingerprint_mismatch` comes with a 400 error when a request on a Claude API message thread (beta) gives a fixed field a value other than the one on the create request. Read the error message to see which fields differ. The candidates are:

- `model`, `tool_choice`, `thinking`
- `mcp_servers`, apart from each server's authorization token
- `context_management`, `output_config`
- the `skills` in `container`
- the top-level `cache_control`
- the set of betas in the `anthropic-beta` header